**Design note for administrators: organization controls over Claude in Chrome in Claude Code**

Claude in Chrome is the browser extension that gives Claude Code its browser automation. Claude performs browser tasks in new tabs that share the browser's login state, so its reach includes any site that the user is already signed into. Several organization-level conditions affect whether Claude Code offers the feature.

*HIPAA.* For Enterprise organizations with HIPAA enabled, the default state of Claude in Chrome is off. A user with the Owner role can enable it under **Organization settings > Claude in Chrome**. The Business Associate Agreement (BAA) between the organization and Anthropic doesn't cover data sent to third-party sites through Claude in Chrome.

*Zero Data Retention (ZDR).* When ZDR is enabled for Claude Code, Claude in Chrome isn't available in Claude Code at all. The difference from the HIPAA case is that the Owner setting has no effect here: the feature stays off even if it was turned on in **Organization settings > Claude in Chrome**, and even if a user passes `--chrome`. Users who run `/chrome` see:

```text
Claude in Chrome is disabled by your organization's policy
```

Outside Claude Code, people can still use the extension where the organization allows it.

*Managed MCP configuration.* Claude Code normally prompts users to install the extension when a task needs the browser and the extension isn't detected. It skips that prompt if the organization blocks the `claude-in-chrome` MCP server with the `deniedMcpServers` managed setting, or deploys a `managed-mcp.json` file without allowing Claude in Chrome alongside the managed set.